**I thought Claude always starts from zero in each new conversation. Can an agent built on the Claude API carry what it learned into the next session?**

It can, with the memory tool. The tool lets Claude store and retrieve information across conversations through a memory file directory. Claude can create, read, update and delete files there, and those files persist between sessions. An agent builds up knowledge over time without holding all of it in the context window.

The memory tool works client-side: Claude issues tool calls for memory operations, and your application executes them and supplies the storage backend. Tool-result clearing and compaction only act on the current context, so neither helps when a new session begins with an empty window.